An Organization Admin is the role that carries out the Claude Platform setup for offering Enterprise Frontier Safeguards (EFS) to customers. Every step happens in the organization that carries the customers' traffic. Approval is a prerequisite: Anthropic must already have approved the company to offer EFS. That approval has a limit, since only some approved companies can offer EFS for a promptable offering.